**`decline` and `cancel` in an MCP elicitation response (Amazon Bedrock)**

`decline` and `cancel` are two values for `response.type` in a `user.mcp_elicitation_response` event, which answers an `agent.mcp_elicitation` event in a beta Managed Agents session on Amazon Bedrock. Send `decline` if the person says no, and send `cancel` if the person leaves without choosing. An answer does not disable the link or take back a consent, and neither does an interrupt, an archive or a delete.

```json
{
  "type": "user.mcp_elicitation_response",
  "mcp_elicitation_id": "sevt_...",
  "response": {"type": "cancel"}
}
```